**Case study: a tutoring company's two change requests**

A tutoring company runs a Claude Managed Agents agent named "math-tutor", currently at version 4. In one week the product team files two requests: give the tutor an additional tool, and launch an assistant that drafts marketing emails.

The lead engineer asks of each whether the result would still be named "math-tutor". The extra tool passes, because it is the same agent with tweaked behavior, so it becomes an update through `POST /v1/agents/{id}`. The email assistant has another persona and purpose, so it is created separately with `POST /v1/agents`.

For the tool, the engineer sends a `tools` array holding the two existing entries plus the new one. Array fields (`tools`, `mcp_servers`, `skills`) are overwritten wholesale, so a list with only the new entry would have removed the others. She leaves `skills` out of the body so that it stays as stored. Sending `[]` or `null` for it would have emptied it.

The update produces version 5, the next sequential integer. A colleague resends the identical body by accident, with no `version` field, and the response still says 5, since a request that changes nothing adds no version. Version 4 remains in the append-only history and cannot be edited.

Lessons were in progress during the change, and those sessions on version 4 carried on unbroken. A later prompt rewrite, version 6, gave worse explanations. The team created new sessions with `{type: "agent", id, version: 5}` until the prompt was fixed.